**Claude already knows a lot about popular products. Can the Claude for commerce shopping agent answer a price or return-terms question from that background knowledge?**

That isn't how the blueprint's shopping agent works. It is grounded in tool results: products, prices, availability, and store terms are stated only when they appear in a tool result within the conversation. For a price or terms question, the answer has to come from what your systems returned.

The cart has a matching rule. A cart write is accepted only when the product ID came back from a catalog or order tool during that same session. An ID from anywhere else isn't accepted.